Six measures guided one security company's side-by-side model comparison: extraction accuracy, schema compliance, hallucination rate, latency, cost, and the amount of human cleanup each result needed. The tasks were representative of Continuous Threat Exposure Management (CTEM), the cycle from identifying exposures to remediating them. The company, Kai, picked Claude and uses its Sonnet and Opus models. Damiano Bolzoni, Kai's CTO, credited consistency: "The combination of analysis, depth, and instruction-following held up across the volume and variety of inputs our customers bring to the platform every day."